**Q: I'm new to these events. A friend told me an English speaker could follow Code w/ Claude 2026 Tokyo, even the Japanese talks, but had to book ahead for office hours. True?**

Yes on both counts. Sessions at Code w/ Claude 2026 Tokyo ran primarily in English, and the ones presented in Japanese were marked on the agenda. Live simultaneous interpretation was available in both directions throughout the event, so English speakers could follow Japanese sessions and Japanese speakers could follow English ones. Office hours were held in English, and attendees had to sign up for them in advance. Demos worked differently: they ran all day on a drop-in basis, and attendees could stop by for one between sessions.